Tomás is an independent consultant on a Claude Pro account who wants Claude to use specialized task tools, and he is unsure what has to be switched on first. Using Skills in Claude requires the setting called "Create and edit files", which is also named "Code execution and file creation". Skills run in Claude's secure sandboxed computing environment.

Who controls the setting depends on the plan. Individual Free, Pro, Max, and Ultra accounts manage it in Settings, so Tomás can enable it himself and then open his skills. On Enterprise plans the admin controls it at the organization level through the code execution switch, so a member there has to ask the admin. If Tomás wants the Claude for Financial Services Skills in particular, those are in research preview and limited to Claude for Financial Services users admitted from a waitlist.